**Finding out which model answered in Slack**

Someone who has asked Claude in Slack for a different model needs a way to verify the change. Since exactly one Claude model produces each response, and the choice is made through an ordinary plain-language request, the evidence appears on the response itself. That evidence is the reply footer in Claude Tag (Team and Enterprise plans), where the model responsible for the message is named.